A firmware developer on a Max plan worked with Claude Code on his laptop almost every day, yet the overview of his month mentioned only his chats and a few cloud sessions.

That overview is Claude's monthly recap (Reflect), available on Free, Pro, Max and Ultra plans with memory on, and his local work is excluded by design. The recap draws on chats, Claude Code sessions and Cowork tasks in the cloud. It is designed to skip Claude Code sessions and Cowork tasks that run only on your computer. It also skips cloud sessions where Anthropic can tell Claude used a tool on your computer, phone or browser, and sessions that use a health integration or your linked accounts in Personal Finance. The time Claude was open during those sessions is still recorded. A line on the recap page states which sources his recap used.